The spelling of `tool_choice`, the Claude API parameter that governs whether Claude calls a tool and which one, changes with the SDK language. The Java and PHP SDKs write it as `toolChoice`. The C# and Go SDKs write it as `ToolChoice`, with a capital first letter. In the Python SDK it keeps the API form, `tool_choice`. All three spellings refer to the same setting, whose options are `auto`, `any`, `tool` and `none`.